**I heard there's a half-price way to call Claude. What's the catch?**

You're thinking of the Message Batches API, part of the Claude API. Messages requests sent through it come with a 50 percent cost reduction:

```
POST /v1/messages/batches
```

The trade-off is that processing is asynchronous. The endpoint is designed for large volumes of Messages requests, so it suits work where nobody is waiting on each individual reply, such as summarizing an archive of several thousand forum threads. The reduction applies to requests that go through the batch endpoint. For a conversational interaction with Claude, the Messages API at `POST /v1/messages` is the endpoint to use.